To measure how well an AI completes real-world legal tasks, Harvey grades model outputs both on what they say and on how they are presented. Accuracy, materiality and hallucination rates count among the measures of substance, while tone, length and formatting are examples of form. The legal AI company runs every model through this proprietary test, which it calls BigLaw Bench.